**`envOptions`: a base for edited tracing options (Anthropic Java SDK)**

`OpenTelemetryOptions.fromEnv()`, stored here as `envOptions`, is the base to use when an Anthropic Java SDK client should keep the OpenTelemetry options that `fromEnv()` read and change only some of them. Calling `envOptions.toBuilder()` opens those options for edits, and the built result goes to the client builder's `.openTelemetry(...)`. This example sets only the tracer provider, using an existing `tracerProvider`:

```java
var envOptions = OpenTelemetryOptions.fromEnv();
var client = AnthropicOkHttpClient.builder()
    .fromEnv()
    .openTelemetry(envOptions.toBuilder()
        .tracerProvider(tracerProvider)
        .build())
    .build();
```